A dashboard for a real-estate listing assistant shows a "limit reached" badge whenever a run's displayed cost equals its limit. Users complain that the badge sometimes appears while the agent is plainly still working.

The badge relies on the wrong signal. In Claude Managed Agents, a session's reported `list_cost` (its consumption at public list rates) is rounded to the nearest cent, which can move it up to half a cent from the exact amount in either direction. Enforcement of the session budget, the spend cap set at creation, compares exact amounts. A session whose reported `list_cost` equals its cap may therefore not be paused yet.

Two signals reliably show that the cap was reached. One is the session going `idle` with `stop_reason: budget_reached`. The other is the 400 returned when a `user.message` event is sent. The developer should drive the badge from those and keep the rounded figure for display.